A podcast network turns transcripts into long show notes with the Claude Message Batches API. Its retry code reads a token from every unfinished result and crashes when one is missing.

Enabling Resumable Messages (beta, header `resumption-2026-10-08`) doesn't guarantee a resumption token, the value used to continue a paused turn. A batch request can stop early with none. A refusal in a batch is one definite case: it never carries a token.

The code should branch before reading anything. For each `succeeded` result, it looks for `resumption` in the message's `stop_details` and takes `token` only when `type` is `available`. Other unfinished results need separate handling: the documented steps for a response that has no token, or, for refusals, the procedure for retrying refused batch requests.